Plan mode in Claude Code pauses Claude's replies to comments on an artifact, the live web page a session publishes to claude.ai. When you send Claude a comment while the session is in plan mode, you see `Comments are waiting on Artifact: <name>`, though the notice may not appear for every comment. Claude doesn't reply until two things happen: you leave plan mode, and you ask it to read and reply. This applies to comment watching, available in Claude Code v2.1.228 or later.